**I've been passing inline arrow functions to addEventListener in my Zoom app, and now I need to unsubscribe from meeting events later on. How do I set that up?**

Store the handler function in a variable instead of writing it inline. The Zoom Apps SDK events reference in the partner-built Zoom plugin for Claude removes a listener with `zoomSdk.removeEventListener`, which receives the event name and the same handler that was earlier given to `zoomSdk.addEventListener`.

```javascript
const handler = (event) => { ... };
zoomSdk.addEventListener('onMeeting', handler);

// Later, remove it
zoomSdk.removeEventListener('onMeeting', handler);
```

In this example `onMeeting` is the event for meeting lifecycle changes, and the `handler` variable appears in both the call that adds the listener and the call that removes it.